Seven interest rate shifts make up the stress test for a bond portfolio reviewed with the partner-built LSEG Financial Analytics Plugin. Three are downward (-200bp, -100bp, -50bp), one is unchanged (0bp) and three are upward (+50bp, +100bp, +200bp), where bp means basis points. Beyond running them, Claude is asked to find which holdings drive the most upside and downside risk. The shifts are passed to the `yieldbook_scenario` tool under the instructions of the `/review-fi-portfolio` command.